**From a typed date to a booked room**

A developer in Claude Code supplies only `2027-03-01`, yet the conversation receives a full request beginning "Find an available room for eight people at 9:00 a.m. on 2027-03-01." Claude Code treats that text as though the developer had written it, and Claude can act on it with the MCP server's `find_available_rooms` and `book_room` tools. The text came from the server, which passed the date to a function and sent back the result. That function, `book_team_meeting`, is an MCP prompt.